An interior designer's booking site needs video consultations, and its developer has a layout question. Should the call sit in one panel beside fabric swatches and floor plans, or take over the whole browser page?

The Zoom Meeting SDK for web has a view for each layout, as described in the Embed Meetings guide of the Zoom plugin in Anthropic's knowledge-work-plugins repository. Component View provides extractable, customizable UI elements. It embeds the meeting in a specific DOM element, one chosen node of the web page, so that developers can build their own UI around it. Client View opens a full-page meeting experience with the traditional Zoom UI.

For swatches beside the video, Component View fits, because the meeting occupies only the element it is given. If the designer prefers the standard full-page call, the developer would pick Client View.